Accounts and the partner directory are covered by seven tools out of a total of 24 in one Claude marketplace plugin. Three of the seven share a prefix: `partner_directory_search`, `partner_directory_manage` and `partner_directory_profiles`. The other four are named `list_accounts`, `partners`, `partner_access_diagnosis` and `partner_artifacts`. All of them belong to EULER, the plugin for managing a partner program and accessing a Partner Data Lake with Claude.